**Refusals, effort, and prompts in the Claude Sonnet 5.6 checklist**

Refusal handling, effort testing, and prompt review are steps in every Messages API migration to Claude Sonnet 5.6. A refusal is a response with `stop_reason: "refusal"`; handle every refusal category and configure fallback, which retries a refused request on another model. For effort, test several levels, set one in `output_config.effort`, and measure your cost. For prompts, review them, since instructions written for another model can work differently on Claude Sonnet 5.6.